A developer who wants Claude to continue a conversation across several turns has to include everything said so far in every request. Sending the earlier user messages is not enough, since the earlier assistant messages belong in the history as well. The reason is that the Anthropic Messages API is stateless, a point confirmed in one of the graded answers in the July 2, 2024 Claude Cookbook guide on retrieval augmented generation.